# Three Requests for a Single File: Download, Metadata and Delete Compared

In the beta Files API of the Claude API, three operations contain the placeholder `{file_id}` in their paths, marking where the ID of a particular file goes. Their addresses look alike, so the differences are worth setting side by side.

| Operation | Method | Path |
|---|---|---|
| Download File | `GET` | `/v1/files/{file_id}/content` |
| Get File Metadata | `GET` | `/v1/files/{file_id}` |
| Delete File | `DELETE` | `/v1/files/{file_id}` |

**Download File and Get File Metadata** share a method. Both are `GET` requests, and the path separates them. With the `/content` segment at the end, the request downloads the file. Without it, the request retrieves the file's metadata.

**Get File Metadata and Delete File** share a path. Each is sent to `/v1/files/{file_id}`, and the method separates them: `GET` fetches the metadata, while `DELETE` deletes the file.

**Download File and Delete File** differ on both counts. A download is a `GET` to `/v1/files/{file_id}/content`, whereas a deletion is a `DELETE` to `/v1/files/{file_id}`, with no `/content` suffix.

Of the three, Get File Metadata is the one that overlaps with both neighbors, matching Download File in method and Delete File in path.